**What is `thinking.display: "summarized"` doing in my pull request?**

*I didn't write this line. It showed up when `/claude-api migrate` moved our tutoring app to Claude Opus 4.8. Safe to delete?*

Keep it if your students see the model's reasoning. On Claude Opus 4.8 and Claude Opus 4.7, thinking summarization is something you have to opt back into, and this setting does it:

```text
thinking.display: "summarized"
```

The `claude-api` skill's `migrate` subcommand covers this under silent default handling. When an app surfaces reasoning to its users and the target is one of those two models, the skill adds the setting so that the code opts back in. The condition is the reasoning being shown to users, so check whether your tutoring interface displays it before you remove anything.